`Create(...)`, `Retrieve(id)` and `List()` are the methods that `client.UserProfiles` offers for user profiles in the Anthropic C# SDK for the Claude API. User profiles are a non-beta feature. The profile id that comes back is the value to pass as `UserProfileID` on `MessageCreateParams`. In the example, `profileId` holds such an id.

```csharp
var message = await client.Messages.Create(new MessageCreateParams
{
    Model = "claude-opus-5-6",
    MaxTokens = 1024,
    UserProfileID = profileId,
    Messages = [ new UserMessageParam { Content = "Hello, Claude" } ],
});
```